**How an unset `desktopHome` reads in Claude Desktop v5.1231.0**

`desktopHome`, a Claude Desktop managed configuration key, got a new unset reading in v5.1231.0 (2026-11-10) for setups where `coworkTabEnabled` is `false`, `chatTabEnabled` is not `true` and Code is on. The release notes gave these readings there:

- Launches after 12:00 PM PT on November 10, 2026: `off`, so people keep only Code.
- From 12:00 PM PT on December 17, 2026: `standard`.
- Versions 4.4212.0 to 4.23118.1: `standard` at launches after 12:00 PM PT on November 10.

An explicit `off` stays `off`. Where a configuration server sends the settings, the key has to be set on that server too.